**`ANTHROPIC_*` environment variables for WIF on Kubernetes: reference**

Five `ANTHROPIC_*` variables in a pod spec give the Anthropic SDK its Workload Identity Federation (WIF) settings for the Claude API. `ANTHROPIC_IDENTITY_TOKEN_FILE` holds the projected service account token's mount path, and the other four hold IDs.

```yaml
env:
  - name: ANTHROPIC_IDENTITY_TOKEN_FILE
    value: /var/run/secrets/anthropic.com/token
  - name: ANTHROPIC_FEDERATION_RULE_ID
    value: fdrl_...
  - name: ANTHROPIC_ORGANIZATION_ID
    value: 00000000-0000-0000-0000-000000000000
  - name: ANTHROPIC_SERVICE_ACCOUNT_ID
    value: svac_...
  - name: ANTHROPIC_WORKSPACE_ID
    value: wrkspc_...
```

`ANTHROPIC_WORKSPACE_ID` is required when the federation rule covers multiple workspaces.